**How tool-result clearing edits a conversation**

Tool-result clearing on the Claude API replaces old `tool_result` blocks with a short placeholder string. The `tool_use` block that preceded each one stays, so the model retains a record that it made the call and with what input, while the bulky response body is gone. A hand-rolled Python version leaves pairs like the one below; the placeholder wording is that sample's own choice.

```python
{"type": "tool_use", "id": "t0", "name": "read_file",
 "input": {"path": "/research/celegans_review.md"}}
{"type": "tool_result", "tool_use_id": "t0",
 "content": "[cleared to save context]"}
```